Anthropic's apt repository is the recommended source for the Claude desktop app on Linux (beta), because installing from it lets updates arrive with the system's regular package updates. Adding the repository uses `curl` to download the signing key and `gpg` to verify it. Fresh Debian and Ubuntu installations may not include these tools. When either one reports `command not found`, this installs both:

```bash
sudo apt install curl gnupg
```